Midway through a rollout, Dmitri decides to pause terminal access to Claude Code at his fintech startup. In the Enterprise Admin Console he turns off **Allow sign-in from Claude Code in terminals and IDEs**. An hour later, one developer's terminal is still sending requests through the company gateway.

Turning the switch off stops Claude Code from starting for signed-in developers, and it shows them why. A session that was already open is different: it can keep using the organization's connection, meaning the provider or gateway on the **Connection** page, along with the settings it already has, until the developer exits.

Dmitri can wait for the developer to exit that session. To stop its model requests sooner, he removes the developer's access to the provider or gateway.